**A teammate pushed an update to the Git repo behind her own plugin, but she's still getting the old behavior. Our Plugins API tool says she has the latest version. What's going on?**

Your tool may be confusing the newest version with the served version, meaning the one the member is actually given. On January 7, 2027, Anthropic began rolling out a change under which a Git-synced update to a member-owned plugin can wait for its content scan while the member keeps the version they already have. During that wait, the newest version and the served version differ.

Update any Plugins API code that treats the newest version as served. The change reaches organizations gradually, so not every organization sees it at the same time.